A relationship manager at a bank spends weeks gathering material from separate systems to write up the risk of lending to a business client, while the client keeps asking when a decision will come. He wonders whether any bank has shortened this.

One has, according to Anthropic's guide "Building Effective AI Agents." It cites a retail bank where AI agents, language model systems that direct their own processes and tool use, transformed credit risk memo creation. The work used to take relationship managers weeks of manually reviewing ten different data sources. The guide reports that it now delivers 20 to 60 percent productivity gains and cuts credit turnaround time by 30 percent. The two numbers answer different concerns: the first is about how productive the work is, and the second is about how long the credit process takes.